A fitness app's backend team has a signing certificate with 60 days left and plans to deal with it next month. They supplied that certificate authority (CA) and its key when deploying their Claude Enterprise MCP tunnel, which shows up as `caSecret` in Helm values or `--ca-dir` on the Docker Compose `setup` service.

They are already late. The tunnel's setup component gives each server certificate a 90-day life and refuses a CA that expires sooner than that, so a supplied CA should be replaced more than 90 days before its expiry. Their procedure is **Replace your own CA**. It places the CA key inside the deployment, so it applies only to installs like theirs. Teams that supplied no certificate, or only a server certificate, follow different procedures.